An account under investigation may need its open Claude sessions closed before anyone has decided whether the member should be removed. A Claude Enterprise admin can do that, and can respond the same way to a stolen laptop or a security incident, by signing the member out on all browsers and devices while leaving their membership in place. Because the action reaches the person's whole Claude account, it also ends their sessions on an individual plan and in other organizations. The Admin API endpoint for this, currently in beta, is `POST /v1/organizations/users/{user_id}/sign_out`, called with a key that has `write:members`.